Agent sprawl, meaning too many bots, no visibility and unpredictable costs, came up in nearly every early enterprise conversation Asana had, according to Chief Product Officer Arnab Bose. CIOs reported dozens of point-solution bots scattered across departments. Asana answered with split control (admins decide on access, while users decide which agents are active, what they reach and what they do), an auditable record of each action in task history, and a rule against training models on customer data. Bose said the last of these means customers can use Asana AI Teammates without writing new governance policies.